# Who can see a Claude Code conversation

Other members of your organization may be able to see a Claude Code conversation if it is a cloud session that was started from Slack or has Team visibility. Your company, too, may have the ability to review your sessions. A teammate has no way to open a local session on their own, since these are kept on your machine by project directory. When you do want to hand a conversation to someone, save it to a file with `/export`.